**`managedMcpServers` and other MCP server keys**

In Claude Desktop on 3P, the third-party deployment of the desktop app, `managedMcpServers` is the managed-configuration key shown as "Managed MCP servers", where MCP is the Model Context Protocol. Four more keys in the Connectors category govern MCP servers: `isLocalDevMcpEnabled` ("Allow local MCP servers"), `allowedPluginMcpServers` ("Allowed plugin MCP servers"), `deniedPluginMcpServers` ("Blocked plugin MCP servers") and `strictPluginOnlyCustomization` ("Block MCP servers from users' and repositories' Claude Code files"). All five also work with the Admin Console.